A 400 after setting `tool_choice` to `any` or `tool`, thinking blocks invalidated by an edit to an earlier turn, and thinking blocks dropped by another model are the three breaks that follow a move off Claude Fable 5. The other models able to read those blocks are Claude Mythos 5.1, Claude Fable 5.2 and Claude Mythos 5.2. The tokenizer, 512-token cache minimum, `refusal` stop reason, always-on thinking and lack of prefill and sampling parameters carry over, with 1M default context and 128K max output. The model is Claude Fable 5.1 (`claude-fable-5-1`).